A landscaper tries to connect his bank from Claude Desktop on the office computer. A browser opens, the page seems slow, he reloads it, and the connection fails. That browser happens to be signed in to his wife's Claude account.

He is setting up Personal Finance, Claude's beta for Pro, Max, and Ultra plans in the US, which connects to banks through a network called Plaid. From Claude Desktop, Plaid opens in the default browser; on Android, it opens in a browser tab. When a link from either platform fails, he should finish in the browser that Claude opened and avoid reloading Plaid's page. Claude Desktop adds one requirement: that browser must be signed in to Claude with the same account as the desktop app, so he signs in there as himself before trying again.